Narrowing a TRES Finance ledger link to particular wallets or counterparties means matching the kind of value to the right parameter. Organization-owned wallets go by numeric database ID into `internalAccounts`, and wallet groups go by ID into `tags`, where `no-label` selects unlabeled ones. An external sender or receiver on a sub-transaction, who may not be a named contact, goes by raw address into `thirdPartyAccounts`. Contact group IDs belong in `customNameLabelTags`, and raw unidentified address strings in `addresses`. Several values are joined with commas, according to tres-ledger-link, a skill of the TRES Finance plugin for Claude Code.